**Q: I was browsing the anthropics/knowledge-work-plugins repo and found a RUNBOOK.md in the Zoom plugin's cobrowse folder. What is it for, and when should I open it?**

That file is the Cobrowse 5-Minute Preflight Runbook. It lives at `partner-built/zoom-plugin/skills/cobrowse-sdk/RUNBOOK.md`, inside the `cobrowse-sdk` skill of the partner-built Zoom plugin, a Claude plugin for planning, building and debugging Zoom integrations. Open it before any deep debugging, since its purpose is to catch the most common Zoom Cobrowse failures quickly. It walks through the customer and agent roles, where the PIN comes from, JWT claims, session order, the distribution pattern and browser security constraints, then ends with quick checks and a short decision tree.